The month-end-prep skill in Anthropic's small-business plugin is meant to be used directly in one situation only: the owner wants the reconciliation alone, with no forecast refresh and no distribution. Its description offers four example requests for that case: "just reconcile, no packet," "what's missing from the books," "flag the duplicates and missing receipts," and "write the P&L narrative for this month." A request to close the month goes to the /close-month command instead.